A `server_tool_use` block is part of a Claude API response that involved a server tool, one that Anthropic executes. These blocks show what ran and what came back. In the common case execution is complete when the application sees them, so its job is to enable the tool and read the final answer. Two main exceptions apply: a paused loop (`pause_turn`) and a turn that also calls a client tool.